`_additionalHeaders()`, `_additionalQueryParams()` and `_additionalBodyProperties()` are accessor methods on a built params object in the Anthropic Java SDK, for example a `MessageCreateParams`. Each gives access to one group of undocumented Claude API parameters that was set earlier on the builder. They correspond, in order, to the builder methods `putAdditionalHeader()`, `putAdditionalQueryParam()` and `putAdditionalBodyProperty()`.